Delegated access to smart reports, in Claude Enterprise, lets team leads or department heads run reports on Claude usage without becoming admins. A person with this access, called a delegate, works within limits. They can report only on the groups, departments, or cost centers assigned to them, and a whole-organization option is never offered. The reports visible to a delegate are the ones they ran and the ones other people share with them.